Priya, an organization Owner at an engineering consultancy, is letting Claude in Slack call AWS through one of the company's IAM roles. She pastes the role's ARN into the **Role ARN** field of Claude Tag's **Connect an AWS role** dialog, under **Cloud roles** on the **Federated agent access** page, and the dialog shows:

```text
Enter a role ARN like arn:aws:iam::123456789012:role/ClaudeTag
```

The message means the field rejected what she typed. The usual cause is that the ARN belongs to the AWS GovCloud (US) or AWS China partition, and roles in those partitions can't be connected to Claude Tag. Priya should first check which partition the role's account is in. An accepted value looks like the example in the message, and the role's name becomes the connection's name.